A mid-conversation system message is a message with `role: "system"` that a developer places in the Messages API `messages` array after a user turn. Launched on May 28, 2026 for Claude Opus 4.8, the feature preserved prompt cache hits when instructions changed during a long-running session. No beta header was required, but the position of the message was subject to placement rules. The outline below shows roles only.

```json
{
  "model": "claude-opus-4-8",
  "messages": [
    { "role": "user" },
    { "role": "system" }
  ]
}
```